mcp-server-fhir, in the anthropics/healthcare repository, guards against SSRF (server-side request forgery) by hostname pattern rather than at the socket level. Literal private IPs, literal link-local IPs and known metadata hostnames are rejected. A hostname that DNS-resolves to a private IP is not, which the README labels TOCTOU (time-of-check to time-of-use). According to the README, the gap is mitigated by the user's-own-machine threat model, and full socket-level filtering is a follow-up.